Chip designers at a semiconductor firm vary so widely in Claude Enterprise spending that a fixed dollar alarm misses sudden jumps. Comparing each person with their own previous week works better.

Request the trailing 2 weeks of daily cost from the Usage and Cost Analytics API, using the Python SDK and an Admin API key with `read:analytics`:

```python
import anthropic

client = anthropic.Anthropic()

cost_rows = client.beta.organization.analytics.cost.list(
    starting_at="2026-06-09T00:00:00Z",
    ending_at="2026-06-23T00:00:00Z",
    time_bucket_width="1d",
    actor_types=["user_actor"],
    group_by=["actor"],
    limit=1000,
)
```

Collect every page and group the rows by `group.actor.user_id`. Total the latest 7 days and the 7 before them, then flag anyone whose recent total exceeds the earlier one by your multiple, such as three. Cost for recent days can still change, and the final day might be partial; shifting both dates 1 day earlier leaves it out.